**Two ways to create a Managed Agents text block in Java SDK v3**

Text is all that a beta Managed Agents text block needs from you in v3 of the Claude Java SDK, which targets Claude API version `2026-10-21`. Remove the line that set the single-value type from existing builder chains:

```java
// Before
BetaManagedAgentsTextBlock.builder()
    .type(BetaManagedAgentsTextBlock.Type.TEXT)
    .text("Hello Claude!")
    .build();

// After
BetaManagedAgentsTextBlock.builder()
    .text("Hello Claude!")
    .build();
```

Because exactly one required field remains, the class also offers a shorter route, the factory method `BetaManagedAgentsTextBlock.of("Hello Claude!")`.